`matter-intake` is a skill in the litigation-legal plugin, which lives in Anthropic's claude-for-legal GitHub repository. It is invoked as `/matter-intake` and accepts a matter name as an optional argument. Its job is to bring a new litigation matter into the portfolio that an in-house counsel manages. The skill's description says to use it when the user says "new matter" or "intake this matter", or otherwise wants to add a matter to the portfolio.